**Capping Claude's follow-up searches**

One web search already gives Claude several results, yet Claude might look at them and search again. A developer using the Claude API's built-in web search tool can put a ceiling on that behavior and so avoid an excessive number of API calls. The ceiling is set in the tool's schema, for example in Python:

```python
web_search_schema = {"type": "web_search_20250305", "name": "web_search", "max_uses": 5}
```

The field that does this is `max_uses`, and the value 5 lets Claude perform up to five searches.